# Two Modes of the Zoom Apps Layers API: Scope and Audience

The Zoom plugin in Anthropic's `anthropics/knowledge-work-plugins` repository is a partner-built Claude plugin for planning, building and debugging Zoom integrations. Its `zoom-apps-sdk` skill includes an example file, `examples/layers-camera.md`, that explains camera mode of the Zoom Apps Layers API by setting it beside the other mode, immersive mode.

Scope is the first distinction the example draws. An app in immersive mode controls the entire meeting view. An app in camera mode has a narrower reach: it overlays content on one person's camera video, and that person is the user running the app.

The `drawParticipant` method, which places a participant's video on the rendered view, differs along the same line. Immersive mode lets an app draw any participant with it. Camera mode restricts it to the user alone, so a camera mode app can draw its own user's video and cannot draw a colleague's.

A narrow scope does not make camera mode private. Everyone in the meeting sees what either mode produces. Immersive content is shown to all participants, and camera mode content also reaches all participants, though it appears only on the video feed of the user who is running it. If one presenter adds a company-branded border in camera mode, the other attendees see that border around the presenter's video and around nobody else's.

The example assigns each mode a purpose that matches this reach. It recommends immersive mode for custom layouts and camera mode for personal overlays and branding, and its camera mode samples include a branded frame and a name tag.